**Q: I'm new to TRES Finance and there seem to be several "balance" reports with nearly the same name. How do they differ?**

There are five, according to the `tres-report-advisor` skill in the TRES Finance plugin for Claude Code. Asset Balances (`RAW_BALANCES`) shows current balances with quantity, fiat value and cost basis. Asset Balances V2 (`RAW_BALANCES_V2`) also shows current balances, in a cleaner layout for sharing. Two reports look backward: Asset Balances + Time Capsule (`HISTORICAL_BALANCE`) reconstructs balances at a past date with no prior commit needed, while Asset Balances - Archives (`ARCHIVED_BALANCES`) reads a specific past commit snapshot. Balance Trends (`BALANCE_TRENDS`) compares the current balance with the previous one for change detection. The codes in parentheses are API types, the identifiers used to generate each report programmatically.